**Reply to a request: connecting a cost tool that accepts only a key**

Hi Dana,

You asked which credential the new cost-tracking tool should use for our Claude Console organization. Its settings screen has a single field for a key, which settles the question. A tool that takes only a key gets a Console Admin API key. The alternative, an access token with the `org:admin` scope, fits a person at a terminal or an automated job whose platform has an identity provider. A job with no identity provider would use a key, like this tool.

Before approving, consider the reach. A Console Admin API key offers no scopes, so the tool could manage the whole organization the key was created in, not just read costs. You may remember narrower keys from our Claude Enterprise organization on `claude.ai`. Those are Enterprise Admin API keys, which are confined to their scopes, and Console keys don't work that way. In addition, if the Safety Cases API is available to us when the key is created, the key will be able to read and respond to our Safety Cases, and that access can't be left out. Please limit who creates and holds it.

If you go ahead, someone with the admin role does this:

1. Sign in and open `platform.claude.com/keys/admin-keys`.
2. Click **Create admin key**, name the key, and select a key expiration.
3. Click **Add**.
4. Copy the secret right away and save it in the secrets manager. It starts with `sk-ant-admin01-`, and the full value never appears again.

Tomasz